**Warning about unusable MCP servers in an Agent SDK application**

Logging a warning when an external tool server is unavailable takes a few lines inside the message loop of a Claude Agent SDK query. Wait for the init message and keep the MCP servers whose status is `"failed"` or `"needs-auth"`. Leave `"pending"` out, because it isn't a failure on its own. In Python:

```python
if isinstance(message, SystemMessage) and message.subtype == "init":
    for s in message.data.get("mcp_servers", []):
        if s.get("status") in ("failed", "needs-auth"):
            print(f"Unavailable MCP server: {s['name']}")
```

TypeScript code tests `message.type === "system" && message.subtype === "init"` and then calls `message.mcp_servers.filter((s) => s.status === "failed" || s.status === "needs-auth")`.